**Summaries that link back to experiments and notebooks**

Scientists whose experiments, notebooks and structured records live in their R&D platform may want to ask about that work and then check the answer against the original entries. In Claude for Life Sciences, the Benchling connector does this for Benchling data: Claude replies with a summary and links that lead to the underlying records. The access permissions already in place stay in force when the connector is used.